When the `ant` CLI prints an error, `cmd/ant/main.go` escapes control characters in it, so reviewers do not report such characters in a returned error. They also pass over tests that lack `t.Parallel()` if those tests use `t.Setenv` or the package-level `Command`, and they ignore a `bump go sdk` line under Chores in `CHANGELOG.md`. These three exclusions are among the repository's own rules in REVIEW.md of anthropics/anthropic-cli.